A fact-checking tool for a local newsroom adds a model to its self-hosted Claude Managed Agents server. The developer knows that this model can't be ordered to use one particular tool and wonders whether the server ever does so.

It does in one case: the server sends a request that forces a single tool only to run a `web_search` or `web_fetch` call. The `forced_tool_choice_supported` field in the model's `models.settings` entry says whether the model accepts such a request. With `false`, the server never forces a tool on that model.

```yaml
models:
  settings:
    newsdesk-model:
      fast_supported: false
      forced_tool_choice_supported: false
      inference_geo_supported: false
```

The last line is an independent field: `inference_geo_supported` states whether the model accepts `inference_geo`. The `fast_supported` line is there because this newly added ID requires it.